**What is the MotherDuck thing in the Claude marketplace?**

MotherDuck has a listing in the Claude marketplace under the tagline "Get answers from your data". The integration connects AI assistants to a user's MotherDuck data warehouse. You can add it to Claude from the listing itself, which carries an "Add to Claude" button. Once an assistant is connected, the listing says you can explore, visualize and manage the data in that warehouse using natural language.